Zero data retention (ZDR) eligibility on Claude Platform extends to the basic way of using Claude, which is sending a prompt and getting a generated response back. Apart from restrictions that apply to Covered Models, such standard calls have the ZDR status "Eligible". They are made at `/v1/messages` and belong to the Messages API.